# Worked example: auditing a Code Mode call in OpenTelemetry

An engineer collects OpenTelemetry events from Claude Code v2.1.329 or later, the minimum for using Code Mode with events and metrics on. Code Mode is the experimental feature in which Claude writes JavaScript and the `REPL` tool runs it. The session ran in auto mode, where a classifier reviews each piece of code before execution. The engineer wants to know why a `Bash` call was allowed.

**Step 1: find the call.** The backend holds `tool_decision` and `tool_result` events under the name `Bash`, as for any other Bash call. Filtering on `tool_use_id` values that start with `repl_` or `toolu_cc_` keeps only the calls made from code. The filter drops the `REPL` tool's own events, since they have neither prefix.

**Step 2: notice the missing field.** The call has no `classifier_verdict`. This is normal for a call that the classifier's review of the code covers.

**Step 3: join on `request_id`.** The engineer takes the call's `request_id` and searches the `REPL` tool's `tool_decision` events for it. The verdict is there. If the search returns more than one event, the events can't show which piece of code issued the call, and the audit should record that ambiguity.

**Step 4: weigh `OTEL_LOG_TOOL_DETAILS`.** Before setting this variable, consider what Code Mode can move around: the code may read a value, such as a token stored in a file, and pass it to a later call. If the backend shouldn't receive values like that, the variable stays unset.